**Which Ubuntu dependencies are advised rather than required for Zoom's Linux SDK**

Someone sorting an Ubuntu 22/23 dependency list into must-have and nice-to-have packages can place seven in the second group: libdbus-1-3, libglib2.0-0, libgbm1, libxfixes3, libgl1, libdrm2 and libgssapi-krb5-2. Installing them is advised, though not mandatory. That classification, optional but recommended, is the one given for the Zoom Meeting SDK by the Linux reference inside the partner-built Zoom plugin for Claude, in the anthropics/knowledge-work-plugins repository.